Curriculum staff at a robotics kit company want a complete teacher's handbook in one go, yet the draft ends mid-sentence at the output limit. Their developer currently asks Claude to start over and hopes for a shorter version.

Resumable Messages, in beta on the Claude API, let the turn pause and continue in a later request. Two settings enable the feature together: the beta header `resumption-2026-10-08` and the request field `"resumption": {"type": "enabled"}`. The opening request has no token. In the Python SDK, `betas` sends the header:

```python
import anthropic

client = anthropic.Anthropic()

with client.beta.messages.stream(
    model="claude-opus-5-6",
    max_tokens=32768,
    messages=[{"role": "user", "content": "Write a full teacher's handbook for our robot kit."}],
    resumption={"type": "enabled"},
    betas=["resumption-2026-10-08"],
) as stream:
    response = stream.get_final_message()
```

If the response pauses with a token in `stop_details.resumption`, the next request keeps the header and adds that value as `resumption.token`. The feature is intended for long responses, and a short one might not get a token.